**Why a removed channel can reappear in Claude Tag**

A Slack channel that was removed from Claude Tag can come back under a new identifier, because Claude's next use of the channel can set it up again. The cause is that the channel's own `enabled: false` setting is deleted together with its other settings, which returns the channel to inheriting. For this reason, anyone who wants to keep Claude out of a channel cannot rely on the Claude API's beta Remove Slack Channel endpoint (`DELETE /v1/organizations/claude_tag/slack_channels/{id}`) to do it.